Before planning to cut the cost of re-caching a conversation after a refusal, check which Claude API the workload runs on. A workload built on Managed Agents has no such discount available. A workload that calls the Messages API can get one, in beta and on select models, by passing a token from the refusal to a retry on a different model. That mechanism is named fallback credit, and the Messages API is the only place where Claude Platform supports it.